Marta runs the help center for a bike-rental company. Her search tool stores a numeric fingerprint of each article's body text only, and she wants headings and short overviews to count in the matching too.

The Claude Cookbook guide on retrieval augmented generation (RAG, published July 2, 2024) shows this at Level 2, summary indexing. Claude first writes a 2-3 sentence summary of every chunk. The Python method `SummaryIndexedVectorDB.load_data(data_file)` then joins three parts into one string per chunk, in the order heading, original text, summary, separated by blank lines:

```python
texts = [
    f"{item['chunk_heading']}\n\n{item['text']}\n\n{item['summary']}" for item in data
]
```

Each combined string becomes a single embedding (the numeric vector used for similarity search) through Voyage AI. The summary is added to the original text and doesn't replace it. The guide's aim is more informative embeddings, which could make retrieval more accurate.